Airwallex's plugin for Claude lists three tools that have to do with beneficiaries. Going by their names, one creates a beneficiary, one gets the beneficiary schema and one lists beneficiaries. Two identifiers use the singular word and the listing tool uses the plural, as written on the plugin's Claude marketplace page:

```
create_beneficiary
get_beneficiary_schema
list_beneficiaries
```